**Reading and closing a Claude stream in Go**

Got a stream back from `client.Messages.NewStreaming`. How do I iterate over it, and is there cleanup?

**Answer:** In the Anthropic Go SDK, you loop on `stream.Next()` and take each event from `stream.Current()`. For cleanup, put `defer stream.Close()` on the line right after the stream is created:

```go
stream := client.Messages.NewStreaming(ctx, params)
defer stream.Close()

for stream.Next() {
    event := stream.Current()
    fmt.Println(event)
}
if err := stream.Err(); err != nil {
    log.Fatal(err)
}
```

In this snippet, `params` is the `anthropic.MessageNewParams` for your Messages API request. `Next()` serves as the loop condition, and `Current()` hands you the event for that iteration. Replace the print with your own handling, such as a type switch on `event.AsAny()`. The `stream.Err()` check after the loop reports stream errors.